**Code review: a Managed Agents coordinator with a thin `system` prompt**

The change under review creates a coordinator for a Claude Managed Agents (beta) multiagent session with the Python SDK. `reviewer` and `test_writer` are agents created earlier.

```python
lead = client.beta.agents.create(
    name="self",
    model="claude-opus-5-6",
    system="You are an engineering lead.",
    multiagent={
        "type": "multiagent_20261001",
        "subagents": {"type": "enabled",
                      "predefined_agents": [reviewer.id, test_writer.id, {"type": "self"}],
                      "inline_agents": {"type": "disabled"}},
    },
)
```

**Comment 1, the name.** Rename this agent; `self` should not be used as an agent name. The `{"type": "self"}` entry is shown to the coordinator under the coordinator's own name, so pick something like "Engineering lead" and confirm that no other roster member uses it.

**Comment 2, delegation rules.** The prompt gives no guidance on delegating. It should cover four points: which work goes to which agent, how many subagents run at once, what the lead keeps, and what is too minor to hand off.

**Comment 3, briefings.** Ask the lead to put paths, constraints and the expected report format into every task. Nothing from the lead's conversation is visible to a subagent.

**Comment 4, workflows.** Omitting `workflows` leaves dynamic workflows enabled, which is the default for `multiagent_20261001`. Keep them, write `"workflows": {"type": "enabled"}`, and add a sentence about when a run should start.

Suggested prompt:

```python
system=("Make the change yourself. Then, in parallel, send the changed paths and invariants "
        "to three Concurrency reviewers and the module path and test command to Test writer. "
        "Include constraints and a report format in each task. Do one-line fixes yourself. "
        "For a change across many files, start a workflow run. "
        "Keep design decisions and the final summary for yourself.")
```